**Q: We wrote our own wrapper ages ago because the Anthropic Python client supposedly doesn't retry on 408s. Is that belief out of date?**

It has been out of date since 2023-10-11. On that day, version 0.3.14 of the Anthropic Python SDK (anthropic-sdk-python) made the client retry on 408 Request Timeout responses. The same release also made the client handle a `retry-after` header given in a date format. `retry-after` is the HTTP response header that tells a caller when to try again, and 0.3.14 covered the case where its value is a date. If your wrapper was written against 0.3.13 (2023-09-11) or an earlier version, it predates both of these retry changes.